How far a change should reach decides which call to make in Claude Managed Agents (beta). If one session that is already running needs another tool or MCP server, and the saved agent should stay as it is, `sessions.update()` changes `tools` or `mcp_servers` on that session alone. If future unpinned sessions should behave differently, the agent itself is updated and its version bumped, using `POST /v1/agents/{id}`. One exception applies: for an agent synced with `ant apply`, edit its file and re-run the command.